**One afternoon of work, three records, and a fragile ID check**

At a robotics company, an engineer insists she spent the afternoon in a single Claude Code window, yet the internal review tool shows three entries. The tool's author also validates every ID with a regular expression copied from sample data.

The tool reads local sessions from the Compliance API, which Claude Enterprise organizations use to list conversations run on users' machines. Each local session maps to one client session ID. Opening a new conversation in the client begins a new record, and so does clearing the context, so two context clears in one window produce three sessions.

The regular expression should go. A value such as `clls_01HxKpLmNoPqRsTuVwXyZaBc` is an opaque string whose format might change without notice. Store it and compare it, but do not parse it.